# The `anthropic_beta_vault` data source in the Anthropic Terraform provider

The Anthropic Terraform provider manages an Anthropic organization and its Claude Managed Agents resources as code. It installs from the Terraform Registry under the address `anthropics/anthropic`. The provider is in public beta, and Anthropic warns that continued development may bring breaking changes that require updates to a configuration.

Among the provider's data sources is `anthropic_beta_vault`. A vault, in this context, is a store of credentials that agents use during their sessions, and the data source retrieves one such vault so that a configuration can read its details.

The lookup depends on a single required argument. `vault_id` is a String holding the unique identifier of the vault to retrieve. No other argument has to be set.

Once the vault is retrieved, the data source makes six attributes available, all of them read-only: `archived_at`, `created_at`, `display_name`, `id`, `metadata` and `updated_at`. A configuration reads these values and does not assign them.

Three of the six concern time. Both `created_at` and `updated_at` are Strings that carry a timestamp in RFC 3339 format. The third, `archived_at`, is also a String and records when the vault was archived. Its value is null when the vault is not archived, so a configuration can tell an archived vault from one that has not been archived by checking whether `archived_at` holds a value.